Readability measures whether a legal summary from Claude is clear and easy to understand. The criterion depends on who will read the text. If the audience is not made up of legal experts, the summary should not include legal jargon that could confuse them. Identifying the intended reader is therefore part of applying this success criterion.